Conversations on a legal matter, and the individual messages in them, each get a create tool and a delete tool in one Claude marketplace integration. For the conversation itself the names are `create_matter_conversation` and `delete_matter_conversation`; for a message they are `create_matter_conversation_message` and `delete_matter_conversation_message`. The integration that provides these four tools is LawVu, a platform built for in-house legal teams.